`SELF_HOSTED_AGENT_PROXY_DISABLE_STRONG_TLS` is an environment variable that switches the whole of Claude Code's self-hosted Agent Proxy to the TLS key exchange of its earlier releases. Set it on each copy of the proxy:

```
SELF_HOSTED_AGENT_PROXY_DISABLE_STRONG_TLS=true
```

Restart the proxy, then repeat the request that failed. If that request still fails, remove the variable and restart the proxy again. Do the same once the program, server, or device that refused the default key exchange accepts it.